**Q: I switched Claude Code to Auto-accept, which I understood to mean it approves everything. Why is it still asking me for permission on some commands?**

Auto-accept mode doesn't approve everything. In this Claude Code permission mode, two kinds of action are approved automatically: file edits, and common filesystem commands like `mkdir`, `mv`, and `rm`. Other commands still require your permission, so the prompts you're seeing are expected.

Note that `rm` is among the automatically approved commands, so those won't stop for your confirmation. If you want Claude to work without routine permission prompts, that is a different mode called Auto mode, where a background safety check screens most actions. Shift + Tab cycles between the modes.